If a member of a Claude Team or Enterprise organization deletes a project on Monday and the Primary Owner starts an export on Tuesday, that project will be missing from the result. The same happens to messages and files, and to content removed by enterprise retention settings instead of by hand. A Claude organization data export excludes anything of these kinds deleted before it was initiated.